**One agent, three sources of extra tokens**

A payments-debugging agent built on Claude can waste tokens in several ways at once. It may have 60 tools whose definitions are mostly unused, a growing pile of logs Claude has finished with, and failure figures for many services when only the 3 worst matter. No choice between fixes is required, since each fix removes different content and all three can run together. The unused definitions are handled by tool search, the old logs by context editing (in beta), and the service results by programmatic tool calling.